**`anthropic-workspace-id` stays out of raw requests**

`anthropic-workspace-id` is a header that raw HTTP calls to Claude Models on Google Cloud (Anthropic managed) must not send, because the workspace ID is part of the URL there. `x-api-key` is left out as well. Authentication uses a Google access token as a bearer credential, and the URL comes from the platform's docs page.

```http
Authorization: Bearer <Google access token>
```